# Troubleshooting: Claude Desktop SSH connections from Windows fail or time out

**Symptom.** A Windows device running Claude Desktop can't open an SSH remote session, and the error blames the network or the host.

**Identify the client.** Claude Desktop connects through either an OpenSSH client (`ssh.exe`) or its own built-in SSH client. Open `ssh.log` in the logs directory. A line with `master ready for` marks an OpenSSH connection, and `[SSH2Connection] Connected to` marks a built-in one. When one connection has both lines, trust the later line. The reason for the choice is on the line that contains `this connection attempt uses`.

**Cause 1: a firewall or endpoint security product blocks `ssh.exe`.** When `ssh.exe` launches but has no network access, its connections fail or time out. The built-in client doesn't step in, and the error message doesn't name `ssh.exe`. Allow the program outbound everywhere that Claude Desktop is allowed. Until that rule is in place, set `sshTransport` to `builtin` for Windows devices only. The session's terminal remains blocked, because it runs `ssh.exe` under either client.

**Cause 2: `ssh` rejects the user's `~/.ssh/config`.** Signed in as the user, run this in a Command Prompt window with your own host name:

```
ssh -G build01.corp.example.com
```

An accepted file makes `ssh` print the host's settings. Type the client's full path if a different `ssh` comes first on the `PATH`.

**Cause 3: the private key file is readable by too many accounts.** `ssh` ignores a key file that any account besides the user, SYSTEM, or Administrators can read. Once a sign-in has failed for this reason, Claude Desktop tightens the file's access list where it can and connects again. The old and new lists are both written to `ssh.log`.